**If I add `anthropic_beta_claude_tag_slack_workspace` with our Slack workspace ID, will the apply hook Slack up to Claude?**

No, on two counts. First, that resource manages the Claude Tag settings of a Slack workspace and nothing in the provider connects a workspace. You can make the connection in claude.ai. Second, its `id` argument expects the Claude Tag ID, the one that begins with `slws_`, and not the ID that Slack assigns.

Watch the naming as well. The provider has a resource called `anthropic_workspace`, but it manages a Claude Platform workspace and has no relation to Slack or Claude Tag. The Claude Tag resource relies on the Claude Tag API, which is in beta and offered to Claude Enterprise organizations only.